`read:claude_tag` and `write:claude_tag` are the Admin API key scopes for the Claude Tag API, which reads and changes Claude Tag settings on Slack channels and Slack workspaces. The organization's primary owner creates the key in claude.ai with one of these scopes. When the API entered beta on October 23, 2026, requests also took the `experimental-claude-tag-2026-10-21` beta header. It served Claude Enterprise organizations only and was not available to Claude Platform (Claude Console) organizations.